`client.beta.environments.create`, a TypeScript SDK method, accepts an object with a `name` and a `config` and creates a Claude Managed Agents (beta) environment, the reusable template for session containers. The SDK adds `managed-agents-2026-04-01` automatically, so the call does not mention it. This example selects cloud containers with `limited` (deny-by-default) networking that permits package managers and the agent's configured MCP servers.

```ts
const env = await client.beta.environments.create({
  name: "my_env",
  config: {
    type: "cloud",
    networking: { type: "limited", allow_package_managers: true, allow_mcp_servers: true },
  },
});
```